Which hostnames belong on the certificate? A developer at a film-rental distributor, issuing one by hand so Claude Enterprise can reach a `docs` route, has the request form open and that field blank.

For the MCP tunnel option "Your own server certificate," the order is:

1. In your certificate system, create a self-signed root certificate authority (CA) dedicated to the tunnel, meeting the CA certificate requirements, and save it as `ca.crt`.
2. Directly from that CA, issue `tls.crt` and `tls.key` meeting the server certificate requirements.
3. Add the CA to the tunnel with an Owner.

Using the domain from the tunnel's page, name either the wildcard `*.<your-tunnel-domain>` or each route's hostname, such as `docs.abc123.tunnel.anthropic.com`.

If a CA created for this option is already active on the tunnel, use its `ca.crt` and skip steps 1 and 3, because a new CA takes one of the tunnel's two places.